**Relaying a customer's reply verbatim as the next turn: okay?**

*Claude API agent, async tools. Customer replies get piped in as a bare `user` message. Simple, works. Any catch?*

There is one. While an async call is running, Claude sometimes treats outside text in a `user` message as that call's result. A bare, unlabeled reply is such text. Change two things when your application relays it:

1. Have your code say where the text came from, for example that it is a reply from an outside customer.
2. Don't send the relayed text as a `user` message on its own.

Even after those changes, don't depend on Claude's reading of the reply to hold back a refund, payment or deploy. Gate those steps in your own code.